Twenty minutes before his next meeting, a game studio's lead engineer opens a long list of security bugs and knows he will not reach the end. He wants to be sure that reading from the top is the right use of that time.

The Claude Security plugin for Claude Code writes its human-readable report, `CLAUDE-SECURITY-RESULTS.md`, with this reader in mind. Its `report-spec.md` orders findings by severity first, meaning exploitability and impact, and then by confidence, the `low`, `medium` or `high` word for how certain a finding is. The spec's reason is: "The reader stops partway down; put what matters at the top." Under that order, HIGH findings come before MEDIUM ones, and confidence decides the sequence among findings of equal severity. He can start at the first finding and work down.